Valuing a bond or bond future, fetching FX spot and forward rates, pricing an interest rate swap, or valuing an option with full Greeks are all available to the LSEG Financial Analytics Plugin. So are four kinds of curve (interest rate, credit, inflation and FX forward) and implied volatility surfaces for FX and equities. These capabilities come from the server the plugin connects to, the LFA MCP Server.